The team behind a contract-summarizing tool keeps a spreadsheet of how much text each Claude model can read and write and which features each one has. Someone copied it by hand some time ago, and nobody is sure it is still right.

The Claude Models API replaces that spreadsheet when current information matters. It returns live capability data for each model: the context window, the maximum output tokens, and support for features such as thinking, vision, effort and structured outputs. A cached or static table only records what was true when it was written, so the live query is the better choice here. In the Anthropic Python SDK, where `client` is the SDK client, a lookup for Claude Opus 4.8 reads:

```python
m = client.models.retrieve("claude-opus-4-8")
m.max_input_tokens   # context window
m.max_tokens         # max output tokens
if caps := m.capabilities:
    caps.structured_outputs.supported
```